**Q: Is there anything in the claude.com plugin marketplace that helps me build my own Claude Code plugin, as opposed to just using someone else's?**

Yes. The Plugin Developer Toolkit, whose identifier is `plugin-dev`, is listed in the claude.com plugin marketplace as a development toolkit for building Claude Code plugins. It is a plugin whose job is to help you make other plugins. Its skills deal with creating agents, commands, hooks and MCP integrations, and it also gives guidance on how a plugin should be structured. To begin a new plugin with it, you run `/plugin-dev:create-plugin`, which starts a guided workflow, or you ask a question such as "what's the best plugin structure?" and the relevant skill loads.